Between sales, an auction house keeps its daily catalog-description agent on hold. Then a single estate consignment arrives and needs descriptions today. The developer's plan is to switch the daily timetable back on, wait for it to fire once, and switch it off again.

None of that toggling is needed in Claude Managed Agents (beta). The job is a scheduled deployment, which creates a session each time its cron schedule fires. PauseDeployment suppresses only those scheduled triggers. Manual triggers remain allowed, so RunDeployment works on the paused deployment:

```
POST /v1/deployments/{deployment_id}/run
anthropic-version: 2026-10-21
anthropic-beta: managed-agents-2026-04-01
```

The request also needs an API key. In the Python and TypeScript SDKs, the call is `client.beta.deployments.run`. The same behavior carries a warning: a pause is not a full lock, since any code that calls `/run` can still trigger the deployment.